Zero to $4M ARR (annual recurring revenue) in 4 weeks is the growth figure Anthropic attached to one Claude integration in its November 2025 article "Building AI agents for startups." Application development costs for users fell 99%, the article said, and quality stayed production-ready. The product that received the integration was Bolt, and the company that made the integration was StackBlitz.